`betas` on the `anthropic_beta_memory` resource is an optional list of strings that the Anthropic Terraform provider adds to the `anthropic-beta` header. They are sent in addition to the provider's own `betas` and to `agent-memory-2026-07-22`, which this resource always sends. A change to this list alone updates the resource in place. If the API stops accepting one of the values, correct the list and run:

```shell
terraform apply -refresh=false
```